# Code review: a fake HTTP server for Anthropic Go SDK organization calls

This change adds a route table for a test server that stands in for the API when code calls `client.Organization` methods of the Anthropic Go SDK (anthropic-sdk-go).

```go
routes := map[string]string{
	"Federation.Rules.New":    "POST /v1/organizations/federation/rules",
	"Federation.Rules.Update": "PATCH /v1/organizations/federation_rules/{federation_rule_id}",
	"ServiceAccounts.Update":  "PUT /v1/organizations/service_accounts/{service_account_id}",
	"Users.Update":            "PATCH /v1/organizations/users/{user_id}",
	"Invites.New":             "POST /v1/organizations/invites",
}
```

**Entry 1: wrong path.** The Go selector is nested, but the URL is flat. `client.Organization.Federation.Rules.New` posts an `anthropic.OrganizationFederationRuleNewParams` to /v1/organizations/federation_rules and returns `*anthropic.FederationRule`. That service has `New`, `Get`, `Update`, `List` and `Archive`, so three methods still lack routes.

**Entries 2 to 4: wrong verbs.** All three updates use POST on the path that `Get` reads with GET.

- `Federation.Rules.Update` takes a rule ID and `anthropic.OrganizationFederationRuleUpdateParams`. It and `Get` use /v1/organizations/federation_rules/{federation_rule_id} and return `*anthropic.FederationRule`.
- `ServiceAccounts.Update` takes `anthropic.OrganizationServiceAccountUpdateParams`. It and `Get` use /v1/organizations/service_accounts/{service_account_id} and return `*anthropic.ServiceAccount`.
- `Users.Update` takes a user ID and `anthropic.OrganizationUserUpdateParams`. It and `Get` use /v1/organizations/users/{user_id} and return `*anthropic.OrganizationUser`.

Because each path serves both a read and an update, the fake server has to match on the verb as well as the path.

**Entry 5: correct.** `Invites.New` creates an invite from `anthropic.OrganizationInviteNewParams`. Please add its partner, `Invites.Get`, at GET /v1/organizations/invites/{invite_id}. One fixture can serve both, since each returns `*anthropic.OrganizationInvite`.

**Missing entry.** `ServiceAccounts.New` needs POST /v1/organizations/service_accounts. It accepts `anthropic.OrganizationServiceAccountNewParams` and returns `*anthropic.ServiceAccount`, the same type as that service's `Get` and `Update`.